After hearing a friend describe an assistant that messages her each morning, Hugo, a wedding photographer with a Claude account, wants to know how to get it on his Android phone and his desktop.

The product is Claude Duet, a proactive agent in research preview, and it is a standalone app for iOS and Android, separate from the Claude app. Anyone without access joins the waitlist first, and availability depends on plan and country. When Hugo's turn comes, he opens the invitation email on his phone and follows the setup steps for Android; there are steps for iPhone too. He signs in with the Claude account he already uses. On a computer, he can open Claude Duet on the web at claude.ai.